**Q: Is an agent in Claude Managed Agents stuck with whatever tools ship in the box? I need it to look up stock levels in our warehouse system.**

No. Claude Managed Agents offers a built-in toolset, and it also supports custom tool definitions. A stock lookup that is specific to your business is the sort of thing to describe as a custom tool.

The Tools page of the Managed Agents docs on platform.claude.com covers the built-in toolset, how custom tools are defined, and the wire format for tool results. Look through the built-in tools first to see what is already available, then define what's missing. The Permission Policies page also discusses policies on custom tools, which is useful reading once the lookup exists.